Which environment does a first session use on the self-hosted Claude Managed Agents Docker Compose stack? The stack has its own, and you look it up by name to get the ID that session creation takes. With the `ant` CLI pointed at the local server, list the environments and keep only the `id` of the entry whose name matches:

```bash
ant beta:environments list --format raw \
  --transform 'data.#(name=="compose-sandbox").id' --raw-output
```

The name in that filter, chosen by the stack itself, is `compose-sandbox`.